Claude Science plugins do not work in Claude Code yet. Claude Science, which is in beta and has moved from its standalone app into Claude, can be used in two places: chats in Claude on the web, and chats in the Claude desktop app. Someone who wants to use those plugins should open a chat in one of those two places.